**I always thought prompt caching only looked at the prompt text. If I take Claude Sonnet 4.6 off adaptive thinking and give it a token budget again without touching any messages, the cache should still hit, yes?**

No, the next request will miss. The cached prompt covers the thinking settings along with the text, so changing `thinking` from `{"type": "adaptive"}` to `{"type": "enabled", "budget_tokens": 10000}` alters what was cached even when every message is identical. This holds for a rollback on either Claude Sonnet 4.6 or Claude Opus 4.6, where extended thinking with a budget is deprecated but still works. The same thing happens in the other direction: the first request after moving from a budget to adaptive thinking also misses the cache. Make the rollback between turns.